# Forum thread: "My key is in Google Cloud, so do I follow the Google Cloud steps?"

**Question.** I manage Claude Platform workspaces with the Anthropic Terraform provider. My encryption key lives in Google Cloud, but my provider block uses the Claude API. Which procedure attaches the key to a workspace?

**Accepted answer.** Use the Claude API procedure. Where the key is stored doesn't choose the steps; the platform that your provider block uses does. Whichever platform that is, grant Anthropic access to the key before you attach anything.

With the Claude API, the work has three stages:

1. Apply the `anthropic_external_key` resource, which represents the key in Terraform, with no other change.
2. Validate the key.
3. Set `external_key_id` on the `anthropic_workspace`.

For readers whose provider block points elsewhere:

* **Claude Platform on AWS:** declare `anthropic_external_key` and set `external_key_id` on an `anthropic_workspace`. The act of attaching checks the key.
* **Claude Models on Google Cloud (Anthropic managed):** apply `anthropic_external_key` in Terraform, and then move to the Claude Console, where you verify the key and attach it.

**Follow-up from the asker.** If I attach the wrong key, can I unset `external_key_id` or edit the key resource to point at another one?

**Reply.** Neither works. On all three platforms, a workspace keeps the key you attach: you can't detach it, and you can't swap it. Editing the key resource is closed off too, because its `provider_config` can't be changed from the moment any workspace uses that `anthropic_external_key`. A different key needs a new workspace created with it, so confirm that you have the right key before the step that attaches it.